On Microsoft Foundry deployments hosted on Azure, Claude's web fetch tool retrieves webpages and PDF documents in one version only, `web_fetch_20250910`, which performs basic fetch. Three features of later versions are therefore missing there: dynamic filtering (Claude running code to filter fetched content before it reaches the context window), response inclusion, and cache bypass. A Messages API tool entry for such a deployment looks like this:

```json
{"type": "web_fetch_20250910", "name": "web_fetch", "max_uses": 5}
```